Whichever way a SPIFFE workload obtains its JWT-SVID (signed identity token) for the Claude API, the requesting side and the matching side use one audience. On the requesting side are spiffe-helper, through `jwt_audience`, and the Workload API, through `FetchJWTSVID`. On the matching side is the federation rule in Anthropic's Workload Identity Federation, through its `audience` matcher. The value for all three is always `https://api.anthropic.com`.